# Decision guide: which tool will Claude use in the Claude Desktop Code tab?

Computer use is the feature that lets Claude, in the **Code** tab of Claude Desktop, open your apps, control your screen and work on your machine as you would. It is the broadest of Claude's ways to reach an app and also the slowest, so more precise tools come first.

| Your task | What Claude uses |
| - | - |
| Work in a service for which you have a connector | The connector |
| A shell command | Bash |
| Browser work, with the Browser pane or Claude in Chrome available | One of those browsers |
| Running or testing an iOS app | The iOS Simulator pane |
| None of the above | Computer use |

The last row covers native apps, hardware control panels and proprietary tools without an API. A desktop tool lacking a CLI, or automation that works only through a GUI, is a typical case.

If iOS testing is all you need, leave computer use off. The iOS Simulator pane doesn't rely on screen control and works without it being enabled.

Turning computer use on doesn't give Claude full control of every app. Per-app access tiers limit browsers to view-only and limit terminals and IDEs to click-only, which steers Claude toward the dedicated tool.

Weigh the trust boundary before choosing it. The sandboxed Bash tool is contained, whereas computer use operates on your actual desktop and can reach whatever you approve. Claude checks each action and flags potential prompt injection from on-screen content, but the boundary still differs.